To bring the server of a Kubernetes deployment of self-hosted Claude Managed Agents onto a new release, change into the top directory of the new archive, where your copied server values file sits, and upgrade the chart at `kubernetes/server/chart`:

```bash
helm upgrade cma-server kubernetes/server/chart --namespace cma-server -f cma-server-values.yaml --wait
```

The database is migrated before the server starts. Past a few gigabytes of data, Helm needs to be told to keep waiting for that migration, which you do by appending `--timeout 30m`. Autoscaled servers that were stopped aren't started by this command.